**Choosing an exchange from an alphabetical dropdown**

So that picking an exchange mirrors the Tres UI, Claude is told to offer the supported exchanges in a native `<select>` dropdown with a "Connection Guidelines ↗" link next to its label. Entries are ordered alphabetically, A to Z, by each exchange's `displayName`. Two ways of rendering the dropdown are allowed: through `ask_user_input_v0`, or inline within a `show_widget` form. These instructions belong to step EX-1 of the tres-wallets-upload skill in the TRES Finance plugin for Claude Code.